**Limiting how many boxes get ticked**

Conference organizers let attendees register for workshops through an assistant connected to a Model Context Protocol (MCP) server. The rule is at least one workshop and no more than three. So far the developer, Mei, has only written "pick 1 to 3" in the question text.

MCP lets her state the limits in the schema. Both multi-select enum schemas for `elicitation/create` forms, `TitledMultiSelectEnumSchema` and `UntitledMultiSelectEnumSchema` (schema version 2026-07-28), accept two optional numbers. `minItems` is the minimum number of items to select, and `maxItems` is the maximum.

```json
{
  "type": "array",
  "title": "Workshops",
  "minItems": 1,
  "maxItems": 3,
  "items": {
    "type": "string",
    "enum": ["Testing", "Design", "Security", "Data"]
  }
}
```

Since each property is optional, Mei could set only a floor or only a ceiling. The single-select enum schemas have neither property.